The line `No subtitles, no captions, no on-screen text overlays` is a fixed instruction that the QuickDesign skill, in the anthropics/claude-plugins-community repository, tells Claude to put in every prompt for Seedance, one of the video models the QuickDesign CLI can drive. The skill's auto-subtitle reference cites the `no-music-no-subtitles.md` rule for this. Claude is never to let Seedance burn its own subtitles through the prompt. According to the reference, such captions hallucinate, with partial sentences, paraphrased words and wrong timing.

```
No subtitles, no captions, no on-screen text overlays
```